A bookmarked Claude Console link keeps dropping a developer into her personal test organization. She is trying to configure safeguards for a food distributor's supplier-email assistant on Claude Platform on AWS, and none of the company's workspaces show up.

Claude Console links open in whichever Anthropic organization the browser is signed in to, so the sign-in has to come first. She goes to the **Claude Platform on AWS** service page in the AWS Console, selects **Admin**, and clicks **Sign in**. That gives her the Admin role in the Claude Console, and links that she follows afterward land in the right organization.

The Admin role is one of three prerequisites for setting up Enterprise Frontier Safeguards (EFS), which is in beta. The other two are access to EFS for the distributor's organization and IAM permissions for her IAM principal.